`tool_use` is the `stop_reason` that the Claude API returns when Claude stops to call client tools, the tools your code runs. A response with a client `tool_use` block waiting on you never reports `pause_turn`, even if a server tool call in it is also unfinished. To continue, send the response back as an assistant message and add a new user message that holds the client `tool_result` blocks.